Reloading your authorization endpoint with one extra parameter makes a test server behave as if a new user had chosen Claude as the sign-in option. To get there in the beta connector sign-up flow, register the server in Claude as a custom connector and connect it. Once the endpoint's URL is in the browser, extend it, load it again, and press the button on your optional **Continue with Claude** page if one exists. The text to append is:

```text
&idp_hint=claude
```